Staff at an aquarium want their feeding-log agent to share notes faster, report removals without applying them, and shut down cleanly on Ctrl-C. The agent uses memory stores on Claude Managed Agents (beta) in a self-hosted sandbox, so the Python SDK's `EnvironmentWorker` handles all three.

```python
import asyncio
import contextlib
import os
import signal
from anthropic import AsyncAnthropic
from anthropic.lib.environments import EnvironmentWorker


async def main() -> None:
    environment_key = os.environ["ANTHROPIC_ENVIRONMENT_KEY"]
    environment_id = os.environ["ANTHROPIC_ENVIRONMENT_ID"]
    async with AsyncAnthropic(auth_token=environment_key) as client:
        worker = EnvironmentWorker(
            client,
            environment_id=environment_id,
            environment_key=environment_key,
            workdir="/workspace",
            memory_sync_interval=10,  # seconds
            memory_sync_deletions="log_only",
        )
        task = asyncio.create_task(worker.run())
        loop = asyncio.get_running_loop()
        for signum in (signal.SIGINT, signal.SIGTERM):
            loop.add_signal_handler(signum, task.cancel)
        with contextlib.suppress(asyncio.CancelledError):
            await task


asyncio.run(main())
```

The environment key serves both as the client's `auth_token` and as the worker's `environment_key`. Syncs happen at most once every 10 seconds, and deletions are only logged. `worker.run()` runs as an asyncio task that either `SIGINT` or `SIGTERM` cancels. The working directory, `/workspace`, must exist before the worker starts.